Students at a coding bootcamp upload homework, and a grading assistant fetches each submission with a custom tool. The developer plans to let Claude gather a whole cohort's work from one script and pass the files along exactly as uploaded.

With programmatic tool calling on the Claude API (code execution tool version `code_execution_20260120` or later), Claude's code runs in a container and receives each tool result as a string. A string can hold anything, including code snippets or executable commands that the execution environment might process.

Homework is user input and is mostly code, so it carries a code injection risk if the output is interpreted or run as code. The same warning covers any user-defined tool that returns data from external sources. The developer should validate what the submission tool returns before sending it back in the `tool_result`.